If the system you want pushing events into Claude Code has no plugin, you can build your own channel for it. While channels are in research preview, `--channels` takes only plugins from the Anthropic-maintained allowlist, or from your organization's `allowedChannelPlugins` list if an admin set one. With anything else, Claude Code starts normally but the channel doesn't register. To test your work in progress, name it in either the `server:<name>` form or the plugin form and load it with the development flag, `--dangerously-load-development-channels`:

```
claude --dangerously-load-development-channels plugin:<name>@<marketplace>
```

An organization with `channelsEnabled` turned off blocks that flag too.